A chart legend can fall short in two opposite ways: it can leave a mark on the canvas unexplained, or it can spell out what its own entries already make plain. Catching both before a user is shown the results is a task that Anthropic's eval-audit-and-sweep skill gives to Claude. Once the sweep PNGs exist, Claude reopens them, sanity-checks them from the viewpoint of someone seeing them for the first time, and corrects what it finds.